Notion, Canva, Figma, and Stripe each appeared in Anthropic's list of ways to use Claude with connected tools, published on July 14, 2025 with the launch of the Claude connectors directory. With Notion, a user could turn Claude discussions into organized roadmaps. With Canva, creative briefs could become social media posts. Figma files could be turned into production-ready code, and Stripe offered access to customer data and payment information.